**Finding a watch's ID and real deadline (Python Agent SDK)**

To learn which deadline a background watch actually received, code using the Python Agent SDK reads `timeoutMs`, a millisecond value in the `Monitor` tool's output. The ID of the background monitor task sits beside it under `taskId`. No watch runs without a deadline, which is why the `persistent` key holds False. The remaining key in the result is `keptInSandboxByCheck`, whose type is `bool | None`.

```python
# output is the Monitor tool's output dict
task_id = output["taskId"]
deadline_ms = output["timeoutMs"]
```